Turning Claude in Chrome off with a single Claude Code command still works in version 2.1.285: if it was on, `/config chrome=false` disables it. Enabling it by default with the matching command does not work the same way anymore. That release changed the command below so that it points the user to the /config panel instead:

```
/config chrome=true
```